**Q: Key bindings for the code-modernization rule review deck?**

A: The review deck in the code-modernization plugin for Claude Code, opened with `/modernize-review-pane`, pages through business rule cards and takes single digit keys from an empty prompt:

| Key | Action |
|---|---|
| `1` | Confirms the rule |
| `2` | Marks the rule wrong |
| `3` | Sends it to discussion |
| `4` | Goes back |
| `5` | Skips |
| `6` | Shows the cited legacy lines |
| `7` | Takes a verdict back |
| `0` | Closes the deck |

A reviewer unsure about a card can press `6` to read the legacy code that the rule cites before giving a verdict, and `7` undoes a verdict given by mistake.